`list_prompts` is the method in a Python MCP (Model Context Protocol) client that reports which prompts the MCP server offers. It awaits the session's own `list_prompts()` method and returns the `prompts` field of the result, typed as `list[types.Prompt]`. The method takes no arguments besides `self`.

```python
async def list_prompts(self) -> list[types.Prompt]:
    result = await self.session().list_prompts()
    return result.prompts
```